**Session `reservations` in the Zoom Events API**

The `reservations` path under a session is where the Zoom Events API manages session reservations. It takes three methods, as listed in the Events reference of the partner-built Zoom plugin for Claude: GET lists the reservations, POST adds them and DELETE deletes them. All three use one path template, identified by event ID and session ID.

```
GET    /zoom_events/events/{eventId}/sessions/{sessionId}/reservations  ListSessionReservations
POST   /zoom_events/events/{eventId}/sessions/{sessionId}/reservations  AddSessionReservations
DELETE /zoom_events/events/{eventId}/sessions/{sessionId}/reservations  DeleteSessionReservations
```